**Getting a token for Zoom Windows SDK authentication**

Authenticating a Zoom Meeting SDK app on Windows requires a JSON Web Token (JWT), which can be made by hand or with a built-in JWT generator. The Zoom plugin in Anthropic's knowledge-work-plugins repository explains that the developer first finds the SDK Key, also labeled Client ID, and the SDK Secret, also labeled Client Secret. Both appear on the "App Credentials" tab of an app reached via "Develop" → "Build App" → "Meeting SDK" on the Zoom Marketplace (https://marketplace.zoom.us/).